**Still on `claude-sonnet-4-6`. Must I upgrade models before adopting the SDK tool runner?**

No upgrade is needed, because `claude-sonnet-4-6` is supported. The tool runner, the beta feature of Anthropic's SDKs that runs tools automatically when Claude calls them, supports these models:

- **Fable:** `claude-fable-5-2`, `claude-fable-5-1`, `claude-fable-5`
- **Mythos:** `claude-mythos-5-2`, `claude-mythos-5-1`, `claude-mythos-5`, `claude-mythos-preview`
- **Opus:** `claude-opus-5-6`, `claude-opus-5-5`, `claude-opus-5`, `claude-opus-4-8`, `claude-opus-4-7`, `claude-opus-4-6`, `claude-opus-4-5-20251101`
- **Sonnet:** `claude-sonnet-5-6`, `claude-sonnet-5-5`, `claude-sonnet-5`, `claude-sonnet-4-6`
- **Haiku:** `claude-haiku-5-5`, `claude-haiku-4-5-20251001`

Two of the identifiers carry a date suffix, `claude-opus-4-5-20251101` and `claude-haiku-4-5-20251001`. Pass your chosen identifier as the `model` argument when you create the runner.